The `/claim-chart` skill in Anthropic's litigation-legal plugin begins by loading the user's role, work-product header, decision posture and document storage from this file:

```
~/.claude/plugins/config/claude-for-legal/litigation-legal/CLAUDE.md
```

When a matter is active, it appends a one-line entry to `history.md` and saves the chart in the matter's folder:

```
~/.claude/plugins/config/claude-for-legal/litigation-legal/matters/<matter-slug>/claim-charts/
```

With no active matter, the chart goes to the practice-level `claim-charts/` folder instead.